**Q: The announcement about Auto mode mentions "client-side checks" and "server-side checks". What do those map to in Claude Desktop on 3P with Amazon Bedrock?**

Both terms describe who reviews Claude's actions in Auto mode, where a safety check blocks the actions it judges risky.

"Client-side checks" means the built-in safety check in Claude Code, which runs Claude Desktop's sessions. It reviews actions when your model provider doesn't, and it ends for all organizations on February 16, 2027, at 10 AM Pacific Time (18:00 UTC).

"Server-side checks" means the model provider's review, which sessions ask for in their requests. An announcement that client-side checks are ending therefore refers to Claude Code's built-in check and not to the provider's review.